Wordsmith's legal platform, which uses Claude, processes email bundles containing hundreds of pages of contracting data. Anthropic's case study describes the steps: the platform deconstructs the agreements, analyzes them against 300-point playbooks (lists of points to check), scrapes linked documents and produces fully marked-up Word documents. The case study puts the accuracy at high-90%. CEO Ross McNairn said of this workflow, "This does what would have taken 3 or 4 days from a paralegal."